**On-call runbook: unfinished turns on requests that use Resumable Messages**

*Scope.* This runbook applies to Claude Messages API traffic that enables Resumable Messages, a beta feature under which a single turn can run across several requests.

**Alert: responses end with `stop_reason: "server_timeout"`**

1. Interpret it. The API ended the request at or before its server timeout. Traffic without Resumable Messages never receives this value.
2. Do not ship the output as final. Only the complete blocks are present in `content`, so handle the response as truncated.
3. Open `stop_details.resumption` and read its `type`.
   - If the `type` is `available`, take the token from that object and resume the turn with it.
   - If the `type` is anything else, the response has no token. Go to the no-token case in Resumable Messages troubleshooting.

**Alert: 400 errors right after a `pause_turn`**

A `pause_turn` response means that the server-side loop running server tools, such as web search, reached its iteration limit. With Resumable Messages on, the way to continue is the response's resumption token. Inspect the failing continuation: one that enables Resumable Messages and carries no token can return a 400 error. Code that only sends the paused `content` back as an `assistant` message is following the procedure for requests without the beta.

**Alert: the refusal counter matches total traffic**

Look at how the counter is computed. Outside the beta, `stop_details` is `null` except on a `refusal`, where it names the policy category. Inside the beta, every response has `stop_details` and its `type` repeats `stop_reason`, so a counter that tests for a non-null value counts everything. Count responses whose `stop_reason` is `refusal`.